**Code review: a Python search tool that feeds `search_result` blocks to Claude**

The function under review builds the `content` of a `tool_result` for the Claude Messages API, using types from the Anthropic Python SDK. A `search_result` block gives Claude citable text with a source and a title. The `hits` argument is the application's own ranked list of matches.

```python
from anthropic.types import SearchResultBlockParam, TextBlockParam

def build_tool_content(hits):
    if not hits:
        raise RuntimeError("search returned nothing")
    return [
        SearchResultBlockParam(
            type="search_result",
            source=hit["url"],
            title="Result",
            content=[TextBlockParam(type="text", text=hit["full_text"])],
        )
        for hit in hits
    ]
```

**Empty searches.** Replace the exception with `return [{"type": "text", "text": "No results found."}]`, and describe failed searches in plain text as well. Claude can then explain the outcome to the user, and the conversation continues.

**Missing citations.** These blocks will yield no citations, since the feature is off unless requested. Pass `citations={"enabled": True}` so that Claude adds references to the text that draws on each result.

**Unbounded output.** A custom tool is the right route for real-time search and dynamic retrieval-augmented generation, but this one returns every hit. Trim the list to the most relevant matches to avoid context overflow.

**Generic titles.** "Result" says nothing about the content. Use a descriptive title that matches each document. Confirm too that `hit["url"]` is a permanent URL in the format the rest of the application uses.

**One block per document.** Passing `full_text` whole makes every citation return the entire document. Split it into logical sections, one `TextBlockParam` each, for finer citation boundaries.